The artifacts space is a dedicated area of the Claude app for artifacts, the apps, tools and games that users make with Claude. Anthropic lists four things it lets users do: browse curated artifacts for inspiration, customize existing creations in minutes, build from scratch through simple conversation, and organize everything in one place. It was introduced on June 25, 2025.